Tomasz maintains an old build workstation and finds a note from a colleague: the Claude Code update "just says `aborted` and quits". On his own laptop, a flaky connection produces a full sentence with an attempt count, so he wonders why the two differ.

The version can explain it. In Claude Code releases before v2.1.202, one dropped connection ended the binary download on the spot, with no retry and only the bare error `aborted`. From v2.1.202, the download is retried, and when the retries don't recover, the message reads `The connection dropped while downloading the update (attempt 3/3: aborted)` with a hint to check the network.

On a version older than v2.1.202, a lone `aborted` during the download points to a dropped connection, and Tomasz can run `claude update` again.